**Reading the support tiers: from the Claude API to the two Microsoft Foundry hostings**

Keep-tail compaction lets a Messages API application replace early turns with a summary while the latest turns continue verbatim. It is a beta, enabled by `compact-2026-09-04`. Its model coverage on the Claude API and Microsoft Foundry is easiest to remember as three steps of subtraction.

**Step one, the Claude API.** Eighteen models are supported: Claude Fable 5.2, Mythos 5.2, Fable 5.1, Mythos 5.1, Fable 5, Mythos 5, Mythos Preview, Opus 5.6, Opus 5.5, Opus 5, Opus 4.8, Opus 4.7, Opus 4.6, Sonnet 5.6, Sonnet 5.5, Sonnet 5, Sonnet 4.6 and Haiku 5.5.

**Step two, Microsoft Foundry (hosted on Anthropic).** Remove Mythos Preview and seventeen remain: three Fable models (5.2, 5.1, 5), three Mythos models (5.2, 5.1, 5), six Opus models (5.6, 5.5, 5, 4.8, 4.7, 4.6), four Sonnet models (5.6, 5.5, 5, 4.6) and Haiku 5.5. Claude Models on Google Cloud (Google managed) has this identical list.

**Step three, Microsoft Foundry (hosted on Azure).** Remove every Fable and Mythos model, then Opus 5.6, Opus 4.7, Opus 4.6 and Sonnet 4.6. Seven are left: Claude Opus 5.5, Opus 5, Opus 4.8, Sonnet 5.6, Sonnet 5.5, Sonnet 5 and Haiku 5.5.

Consider a support bot prototyped on the Claude API with Claude Opus 5.6. Its keep-tail compaction is listed on Anthropic-hosted Foundry and on Google Cloud. It is not listed on Azure-hosted Foundry, where the Opus choices are Opus 5.5, Opus 5 and Opus 4.8. A bot built on Claude Sonnet 5.6 is covered at all three steps.